An IT helpdesk agent in Rust runs scripts that Claude asks for, and a second model takes over whenever the first one declines. The developer's loop executes every requested action in a reply and appends the whole reply to the history, including actions proposed by the model that gave up.

With server-side refusal fallbacks, a beta feature of the Claude API (`server-side-fallback-2026-07-01`), the response contains a `fallback` block marking the handover. In the beta Rust SDK, he finds it with `block.kind() == "fallback"`. Thinking and tool calls placed before that block came from the model that refused. He removes them from `message.content` first, and only then calls `tool_uses()` to get the tool calls or `add_message()` to continue the conversation. The `fallback` block itself stays in `message.content`, so it goes back with the turn.